**User-defined tools: the developer's responsibilities**

User-defined tools, also called custom tools, are functions that you describe to Claude in a Claude API request. The definition is yours to write, including the schema and the description. Execution is yours too: your application parses each `tool_use` block that Claude returns, runs the call, formats the outcome as a `tool_result`, and handles errors. A result sent back from the Python SDK has this shape:

```python
{"type": "tool_result", "tool_use_id": tool_use.id, "content": weather}
```